**404 and 400 responses when removing a Slack channel from Claude Tag**

A 404 on a second attempt to remove the same Slack channel from Claude Tag is expected, since the channel's identifier starts returning 404 the moment the first request returns. A 400 has causes that include a target that is a group direct message and a channel holding configuration that Anthropic's beta Organization API does not manage. These responses come from the Remove Slack Channel endpoint:

```
DELETE /v1/organizations/claude_tag/slack_channels/{id}
```